**Q: I'm new to privacy law outside Europe. What does Anthropic's legal plugin tell me about Brazil and South Africa?**

Both countries appear among the regulations to monitor in the plugin's compliance-check skill, which runs a compliance review on a proposed action, feature or initiative. For Brazil, the law is LGPD. The skill describes it as similar to GDPR, says that it requires appointing a Data Protection Officer (DPO), and names the National Data Protection Authority (ANPD) as the enforcer. For South Africa, the law is POPIA, which the skill says is overseen by the Information Regulator and requires registration of processing.

These are short summaries and not legal advice. The skill itself cautions that requirements change frequently and need checking against authoritative sources.